The **Plugins** page in Claude Desktop on 3P is where users find the local Microsoft 365 connector, the built-in server that calls Microsoft Graph from their own device. It shows up there under **From your organization** once an administrator has deployed its configuration. Selecting **Add** on that page begins the Microsoft sign-in. The connector activates only from managed configuration, so users cannot set it up on their own.